A reviewer returned Luis's test file with a line circled: "Per discussion with the payroll manager." Luis had spoken to the manager himself and does not see why the note falls short.

The audit-support skill in Anthropic's finance plugin (knowledge-work-plugins repository) places that kind of note on its list of insufficient evidence for SOX control testing. The list has five entries: verbal confirmations alone, which must be corroborated; undated documents; evidence without an identifiable performer or approver; generic system reports without date/time stamps; and "Per discussion with [name]" without corroborating documentation.

The conversation can stay in the file once documentation backs it. From the skill's list of sufficient evidence, Luis could attach a signed or initialed approval document, or a system audit log showing who performed the action and when.